`sources.instructions`, in the Anthropic Terraform provider's `anthropic_beta_claude_tag_slack_channel` data source (public beta), is an Attributes List rather than a single object. It names every settings level that contributes text to the `instructions` that Claude Tag gives Claude in a Slack channel. The entries run broadest first, which is the order in which their text is joined. When no level contributes any text, the list is empty.

```hcl
data "anthropic_beta_claude_tag_slack_channel" "example" {
  id                = "slch_..."
  include_inherited = true
}

output "instruction_levels" {
  value = data.anthropic_beta_claude_tag_slack_channel.example.sources.instructions
}
```